**Q: Is there a way to get at Workday from inside Claude? What should I search for?**

Look for Sana from Workday, a plugin listed in the Claude marketplace at claude.com/marketplace/plugins/workday. It connects Claude to Sana, one of the agents that can work through the connector, and the listing sums up its purpose as "Bring Workday agents, data, and actions into Claude." The page has an "Add to Claude" link. In practice the connector lets Sana and other enabled agents draw on Workday information a person is permitted to see and carry out supported actions in Workday. What a given organization can do with it depends on that organization's entitlements and configuration.